**Q: Before I roll this out to my lab, I want to know the scope. Which parts of Benchling can Claude look through, and could a new hire end up seeing projects they aren't on?**

Queries that Claude sends through the Benchling integration can span your whole Benchling environment. That covers three kinds of data:

- experimental results and study data
- notebook content, such as text and attachments
- structured records, such as registry items, inventory and templates

The search is broad, but the results obey the access permissions you have already configured in Benchling. A new hire asking questions through Claude would see only the data that Benchling permits them to see, and nothing beyond it.